**Why doesn't my second Messages API call know about the first?**

*My chatbot sends only the newest user message each time, and earlier turns seem lost. What am I missing?*

The Claude Messages API is stateless by default, so each request must carry the full conversation history. To continue, add the response's `content`, unchanged, to `messages` as an `assistant` message, then add the next `user` message. In Python:

```python
client = anthropic.Anthropic()
messages = [{"role": "user", "content": "Hello, Claude"}]

message = client.messages.create(
    model="claude-opus-5-6", max_tokens=1024, messages=messages
)

messages.append({"role": "assistant", "content": message.content})
messages.append({"role": "user", "content": "Can you describe LLMs to me?"})

message = client.messages.create(
    model="claude-opus-5-6", max_tokens=1024, messages=messages
)
```

The second request contains all three messages, which is how the earlier exchange reaches the model.